**An early-2024 sample repo says Claude tool use "won't work unless you opt in with a beta header." Still true?**

That note is out of date. Anthropic removed the beta header requirement for tool use on May 30, 2024, the day tool use exited beta. The change applied to the Claude API, Amazon Bedrock, and Vertex AI, so it wasn't limited to developers calling Anthropic directly.

A beta header is a request header that opts a call in to a feature still in beta. The sample repo was probably written before May 30, 2024, while tool use was in that state. From that date on, tool use required no such header on any of the three platforms.